**Q: Which Zoom Meeting SDK callbacks tell me about network trouble, and which one gives me meeting details before things start?**

Three methods of the `IMeetingServiceEvent` interface cover this, according to the Windows Meeting SDK guide in the partner-built Zoom plugin from Anthropic's `knowledge-work-plugins` repository. `onMeetingStatisticsWarningNotification` reports statistics warnings such as network issues. `onUserNetworkStatusChanged` reports changes in a user's network quality. `onMeetingParameterNotification` delivers the meeting parameters right before the meeting starts. The signatures to declare in your listener class are:

```cpp
void onMeetingStatisticsWarningNotification(StatisticsWarningType type) override;
void onMeetingParameterNotification(const MeetingParameter* meeting_param) override;
void onUserNetworkStatusChanged(MeetingComponentType type, ConnectionQuality level, unsigned int userId, bool uplink) override;
```